Attendees opening a breakout, an agent scenario in Anthropic's agent-sdk-workshop repository, need to learn six things: what the agent does (one paragraph), what the mock data and setup look like, which command runs it, what to tinker with, which prompts to test, and which edge case to watch. The test prompts number 3-5 and exercise different parts of the scenario. For the edge case, the author compares a lazy agent's behavior with a well-prompted agent's on the judgment test. These six parts form the structure of the breakout's README.